**Should I string-match the "image left out" message to detect a missing MCP picture?**

Don't, because the wording can change. Test the block's `type` instead.

With the MCP connector (beta) on the Claude Messages API, an image from a Model Context Protocol (MCP) tool is sometimes left out by the API. The response carries on, and a `text` block stating that an image was left out takes the image's place. Claude gets that same substitute, so it doesn't have the picture either.

In Python, where `response` came from `client.beta.messages.create` with `betas=["mcp-client-2026-11-21"]`:

```python
for block in response.content:
    if block.type == "mcp_tool_result":
        images = [part for part in block.content if part.type == "image"]
```

Read image data only from blocks that pass this check.